**The unknown-model tier in the Claude apps gateway**

The unknown-model tier is the last-resort rate of the Claude apps gateway's usage meter, which prices requests for spend limits. It charges $5 per million input tokens and $25 per million output tokens. The meter applies it to a model ID it can't place, so such an ID is never free. When this tier is used, the gateway warns at boot and once per ID at runtime.